**Q: When Claude gives generic designs, doesn't that just show it lacks design knowledge?**

Anthropic's authors argue otherwise in "Improving frontend design through Skills" (November 12, 2025, no model version named). In their view, language models often can do more than they express by default. Claude has strong design understanding, but distributional convergence, meaning sampling the safe, high-probability choices that dominate training data, obscures it without guidance. They extend the point past frontend work: any domain where Claude produces generic outputs despite more expansive understanding is a candidate for a Skill, a document of instructions loaded on demand. Their method has four steps: identify convergent defaults, provide concrete alternatives, structure guidance at the right altitude (neither hardcoded detail nor vague direction), and make it reusable through Skills.